**I pressed Ctrl+C to stop my agent. Did that stop it?**

*I was in the chat view from `ant beta:sessions connect` against self-hosted Claude Managed Agents and hit Ctrl+C, expecting that to shut the session down.*

It didn't. In the chat view that the `ant` CLI opens with this command, Ctrl+C leaves the chat and nothing more:

```bash
ant beta:sessions connect "$SESSION_ID"
```

The Claude Managed Agents session keeps running after you exit. So Ctrl+C is the way to get your terminal prompt back, but it is not a way to end a session. If your Compose stack has the console set up, you can still find the session there by selecting **Sessions** in the sidebar.